A new sales engineer, Tomás, sees a colleague ask in Slack whether the launch plan includes Europe. His habit is to leave the conversation, search in another window and paste back whatever he finds, which leaves everyone else guessing in the meantime.

Claude Tag, Claude addressed as `@Claude` in Slack, keeps the whole lookup in one place. The prompt is an ordinary Slack message, and Tomás posts it in the channel where the question came up:

```text
@Claude does the launch plan cover the EU rollout? Quote the relevant section if it's there.
```

Claude searches the connected docs or the channel history and posts progress in that thread while it works. The answer is delivered in the same thread. Searching a docs tool such as Google Drive depends on the channel having that connection; channel history needs none.